**One look for every plant report**

Pages from the Claude for Manufacturing plugin are operating tools for a plant, such as a data quality report or a morning production report, and they are meant to read as one product. A skill therefore reuses the shared colors instead of creating a palette of its own, and it leaves out hero sections, illustrations and marketing copy. These prohibitions are entries in the "What not to do" list of the plugin's house artifact style.